**My long Claude API request timed out and I got nothing back, not even an error body. That has to be an outage at Anthropic, right?**

Not necessarily, because the network between you and the API can cause this. Some networks drop idle connections after a variable period of time, and a request caught by such a drop can fail or time out without receiving any response from Anthropic.

A TCP socket keep-alive can reduce the impact of these idle timeouts on some networks, though it isn't a fix for every network. The Anthropic SDK sets that socket option for you. If you built a direct API integration without the SDK, you can set it in your own code. For long-running requests, also consider the streaming Messages API or the Message Batches API.